Treating every server error as "nothing was saved" is a mistake for scripts that upload plugin versions to the Claude Enterprise Plugins API. Most `5xx` responses mean the version may or may not be stored, and one means it is stored with its registration unfinished: `503 registration_pending`. A script prepares for both cases by reading the plugin before the upload and keeping its `latest_version_id`, the value needed afterward to determine whether the failed upload was stored.